Not every MCP server in the Claude for Healthcare plugin is reached over a URL. Of the seven servers listed in the anthropics/healthcare README, five are hosted and two are bundled with the plugin, running locally over stdio. The two local servers are named FHIR and Contracts Analyzer, and neither has a hosted address.